**Comparison: two Anthropic employees and their Claude Tag habits**

Claude Tag puts Claude inside chat tools like Slack, where it is summoned with @Claude. Anthropic's August 28, 2026 article on internal use profiles two employees who each work with it in a private channel.

| | Hema Thanki | Steph Soderborg |
|---|---|---|
| Team | Product marketing | Product strategy and operations |
| Task | Non-technical collateral for customers and prospects, requested by a sales rep during a launch | Consolidating requests for an upcoming feature, to notify each rep who had asked for a customer |
| Starting material | A Slack thread of more than 15 messages | Search targets, a one-sentence definition of a match, and a seven-entry list from a previous launch as an output example |
| Elapsed time | About 45 minutes | About 26 minutes |
| Result | A review-ready document, shared with the feature's product lead after four versions | Roughly 24 accounts, one line per requester with Slack handle, team, account, and a link to the original ask |

Their working styles differ. Soderborg front-loads the detail, sending full instructions that say where to search, what counts as a match, and usually what the output should look like. Thanki's document took shape through back-and-forth revision.

Thanki makes her day-to-day requests in separate threads of her private channel. There Claude reads whatever she pastes or attaches, searches the Slack workspace and public documentation, and works in the background while updating a progress checklist. Its access is deliberately scoped to the channels and documents it has been granted, and it tells her when it lacks access.